**How to run a Managed Agents session from the `ant` CLI**

Claude Managed Agents (beta) runs work in sessions, and a session created from Anthropic's `ant` CLI names an agent and an environment by ID. If `ant apply` synced those resources from files in your repository, their IDs are already recorded in `claude-lock.json`.

1. Look up the IDs. The lock file has a `resources` object, and each key in it is a file path written the way the `ant apply` plan prints it.

```sh
AGENT_ID=$(jq -r '.resources["./agents/summarizer.md"].id' claude-lock.json)
ENV_ID=$(jq -r '.resources["./environments/cloud.yaml"].id' claude-lock.json)
```

2. Create the session and keep its ID. The `--transform id -r` flags reduce the response to the bare ID.

```sh
SID=$(ant beta:sessions create --agent "$AGENT_ID" --environment-id "$ENV_ID" --title "Task" --transform id -r)
```

3. Give the agent its task as a `user.message` event.

```sh
ant beta:sessions:events send --session-id "$SID" \
  --event '{type: user.message, content: [{type: text, text: "Summarize X"}]}'
```

4. Read the text of the session's events.

```sh
ant beta:sessions:events list --session-id "$SID" --transform 'content.0.text' -r --format json
```

Step 4 lists events and does not follow the session as it runs. To see output arrive live, change the order: open `ant beta:sessions:events stream` first and send the message afterwards, because the stream delivers only events emitted after it opens.